Every night a TypeScript agent tidies a university lab's data-processing scripts while nobody is at the keyboard. Its maintainer, Kwame, wants a firm refusal for anything that would need a person's approval. He has been writing an approval function that always answers no.

The Claude Agent SDK's `dontAsk` permission mode does this for him. It is intended for headless agents that need a hard deny for each call that would otherwise prompt.

```typescript
import { query } from "@anthropic-ai/claude-agent-sdk";

const q = query({
  prompt: "Tidy the processing scripts",
  options: { permissionMode: "dontAsk" }
});
```

In this mode Claude Code denies calls that would show a permission prompt, and it does so without calling `canUseTool`, the callback that handles calls needing approval. One exception applies: a mod that Kwame installed can still approve some of those calls.